A company's discounts, markups, allowances, credit terms, margins, profits, costs and current or projected prices are all off limits on a Model Context Protocol project call, as are its price changes, differentials and other terms of sale. So are pricing policies and price levels across the industry. Even the appearance of discussing or exchanging such information is prohibited. The rule belongs to the MCP Antitrust Policy and holds in every meeting, conference call or forum related to or sponsored by the project.